**Annotated quotations: Stephen O'Brien of Tines**

Stephen O'Brien leads the Product team at Tines, whose automation platform for security and IT teams uses Claude. These statements appear in Anthropic's case study of the company.

**On the mission**
"Our mission is to power the world's most important workflows, which means helping teams across the full lifecycle."
O'Brien went on to list the stages: building and iterating workflows, running them operationally in the background, and monitoring them over time to ensure that things are healthy.

**On Claude**
The models have "consistently topped the leaderboards, with particularly impressive capabilities in code authoring and tool use."
This was his reason for saying that Tines loves the Claude family of models. The remark covers the family as a whole.

**On the goal**
"Our goal, quite simply, is to maximize enterprise AI adoption and drive unparalleled return on customers' investments in AI."
He paired this with a view of Tines as a core solution that enables businesses to harness the full power of AI.

**On what Tines was exploring**
"Right now, one trend is MCP, and we're looking at how we might offer the connectivity power of Tines in more remote places, like Claude Code or third-party AI chat tools that teams have adopted."
The case study says that this approach would help bring Tines' workflow automation to wherever teams are having AI conversations.

**On Anthropic**
"Our work with Anthropic is essential in this regard and we can't wait to see where it goes next."